Replies from Claude sometimes appear in Slack under messages that never named it. Two behaviors explain this: it keeps following a thread once someone has mentioned it there, and it may answer an unaddressed message when it judges a response is warranted. Neither is a promise of an answer, so typing `@Claude` is the way to guarantee one. This is how Claude Tag, Claude in a Slack workspace, decides when to respond.